**What `example.com` matches in each list**

The entry `example.com` means different things in the two host lists of Claude Managed Agents (beta).

| List | Entry | Matches |
| --- | --- | --- |
| `allowed_hosts` (environment) | `example.com` | `example.com` only |
| `allowed_hosts` (environment) | `*.example.com` | Every subdomain, but not `example.com` |
| `allowed_domains` (web tool) | `example.com` | `example.com` and every subdomain |

An agent that needs a site and all of its subdomains requires both `example.com` and `*.example.com` in `allowed_hosts`. In other cases, list exact hosts.